**Worked example: planning an upgrade from Anthropic C# SDK 12.30.0**

A team runs the Anthropic C# SDK at 12.30.0 and has six requirements for its next milestone. The task is to find the release that introduced each one and then the single version that covers them all.

| Requirement | Added in |
|---|---|
| Client support for `system.message` streaming events | 12.31.0 (2026-06-24) |
| The `agent-memory-2026-07-22` beta header | 12.35.0 (2026-07-02) |
| Dreaming | 12.36.0 (2026-07-16) |
| `output_behavior` on dream creation | 12.41.0 (2026-08-19) |
| Self-hosted sandbox memory | 12.42.0 (2026-08-19) |
| Managed Agents vault refresh tokens up to 8192 characters | 12.46.0 (2026-09-04) |

Dreaming takes two rows. Basic support dates from 12.36.0, but `output_behavior`, which selects whether a dream creates a new memory store or updates the input store in place, was added only in 12.41.0. Versions 12.41.0 and 12.42.0 share a date and are still separate releases: self-hosted sandbox memory and Managed Agents web search config came in the second.

The first five rows are met by 12.42.0. On the way there the team also passes 12.40.0 (2026-08-07), which added session budgets, the advisor tool, pinned inference location and skills auto-loading from GitHub.

The last row sets the answer at 12.46.0, the release that raised the refresh token limit to 8192 characters. That version also added a `workspace_id` request option for multi-workspace credentials and named types for organization compliance settings state.